The download link emailed for a Claude organization data export (Team and Enterprise plans, Primary Owners only) comes with three limits. It requires being signed in to the account, it expires 24 hours after it is created, and it may work only once. For these reasons the file should be downloaded right away. A link that has expired or won't open can be replaced by repeating the export process, which produces a new one.